**Why did one of my methods disappear from the RAG comparison chart?**

I'm following the Claude Cookbook's "Retrieval augmented generation" guide in Python. My results folder has three JSON files, but the chart shows two methods.

**Answer:** Check the missing file's keys. The `plot_performance` helper in that guide (published July 2, 2024) only plots a result that contains all five of these metrics:

```python
required_metrics = [
    "average_precision",
    "average_recall",
    "average_f1",
    "average_mrr",
    "end_to_end_accuracy",
]
```

A result lacking any one of them is dropped, and the helper prints a warning that names the method and says it "is missing some required metrics. Skipping." If every result fails this check, you get no chart at all: the function prints "No valid results remaining after validation." and returns. A file with no `name` field is skipped even earlier, while files are being loaded.